**Q: "Failed to decrypt web search result content" hits on every turn in Claude Code, and even /compact fails. A colleague says Claude Code handles this on its own. Who's right?**

It depends on the version. From v2.1.282, Claude Code recovers from three web search decryption wordings: ``Invalid `encrypted_content` in `search_result` block``, ``Invalid `encrypted_index` in `text` block`` and `Failed to decrypt web search result content`. It omits the search calls, results and citations from the request and retries once, so the session goes on without displaying the error.

Your symptoms match the older behavior. Before v2.1.282, Claude Code kept the refused blocks, and each later turn and `/compact` failed identically. On v2.1.281 or earlier, run `claude update` and resume the session. The similar `encrypted_stdout` error has no such recovery.